**List of SemVer exceptions, please**

*Writing our team's upgrade checklist. Anthropic C# SDK: exactly which breaking changes are allowed in a minor?*

The versioning policy for the `Anthropic` package names two categories:

1. Changes to library internals that are technically public but not intended or documented for external use.
2. Changes that aren't expected to impact the vast majority of users in practice.

Apart from these, the SDK generally follows SemVer conventions. For a checklist, each category becomes a question to ask before a minor upgrade. First, does our code touch any public member of the SDK that isn't documented for external use? Second, do we rely on behavior that few other users would? The second category is defined by expected impact, so avoiding internals doesn't rule it out.